**Q: We've got old COBOL and SAS systems that nobody wants to touch, and the migration estimate is measured in years. I've heard AI coding agents can shrink that to months. Is that really what Anthropic claims?**

Yes, that is the claim. Anthropic's guide on scaling agentic coding across an organization says agentic coding tools, meaning AI systems that plan and carry out whole coding tasks with minimal human oversight, let teams across industries more easily migrate COBOL, SAS, and other outdated systems to modern backends. According to the guide, this turns multi-year projects into months-long initiatives. Legacy modernization is one of the four example uses the guide lists for these tools.